Students who choose different wrong answers should be sent to different next steps, which requires one wrong choice at minimum to reflect a prerequisite gap and another to reflect an on-grade confusion. Each such choice stands for a single error, documented where possible, and applying that error to the question's actual numbers has to produce it. Nothing about length, format or specificity may give away the correct choice. These are Claude's multiple-choice rules in Anthropic's `k12-check-for-understanding` skill, where `references/verification.md` is used on the finished files to check that each error really lands on its choice.